**`prefix_mismatch_behavior: "error"` in build tests**

The value `"error"` for `thinking.block_binding.prefix_mismatch_behavior` makes the Claude API return a 400 when content before a thinking block has changed. In a build, send it on every request of real sessions against a preserved-thinking model such as `claude-fable-5-2`, with the beta header `thinking-binding-controls-2026-08-01`. Any change your code makes in those sessions then fails the build.

```json
{
  "thinking": {
    "type": "adaptive",
    "block_binding": {
      "prefix_mismatch_behavior": "error"
    }
  }
}
```

Cover sessions that compact, add tools late, change instructions, switch models, or resume. Plain turns never reach that code.